**Q: A teammate told me `code_execution_20260521` is just another beta build of the Claude API's code execution tool and that I need a special header for it. What did that version actually change?**

It needs no beta header. The version arrived on June 11, 2026, and its change concerns the time limit on each cell, meaning each chunk of code that the tool runs. A cell gets 90 seconds of execution time. `code_execution_20260521` discloses that 90-second limit in the tool description, so Claude knows the ceiling and can budget long-running cells around it. If your workload includes slow steps, such as heavy data crunching, that disclosure is the reason to choose `code_execution_20260521`.